The build container for a Claude-powered astronomy-observation logger holds Python and nothing else. Its owner assumes that an eval from the Claude API skill means adding a JavaScript runtime, since the skill's `runner-scaffold.mjs` runs on `node` or `bun`.

With neither installed, `/claude-api build-eval` does not ask for an install. The runner gets written in the project's language, here Python, against the same output contract. Each variant directory, named exactly `baseline` or `v<N>`, receives these files:

```
baseline/
  results.jsonl
  errors.jsonl
  traces/<id>_rep<k>.json
```

`results.jsonl` holds per-case rows, each trace is a per-case transcript, and fields follow the skill's field reference, `shared/evals/report/SCHEMA.md`. The Python runner also keeps the scaffold's properties, including resume, backoff and a harness-integrity gate that only the user approves.